**Can I have Inference hooks vet only tool calls and skip prompts? And send file bytes without turning on file checks?**

Neither combination is possible, because two of the switches hang off a parent switch on the Inference hooks settings page (Claude Enterprise only).

**Validate tool calls** works only while **Check prompts and tool calls** is on. Turn the parent off and **Validate tool calls** displays as off, and you can't change it. Your AI security server, the endpoint that returns allow or deny verdicts, therefore can't get tool calls without also getting prompts.

**Send file content**, which adds the whole file to file frames, can be turned on only while **Check files** is on. File checks are in beta. To receive file bytes, enable **Check files** first and then **Send file content**.